An attack path found during patch review in the Claude Security plugin for Claude Code has one of three origins, and each has a label. When the patch itself creates the path, the reviewer writes `opened`. If the finding's own exploit can be reached by another route, the word is `still_reachable`. A path that existed before the change and has no connection to the finding is `set_aside`. The chosen word fills the `<kind>` field in the line `1 | <kind> | <the request and the code it reaches>`, as the plugin's patch review brief defines it.